A chess coaching app streams move explanations to players. One short explanation is billed for far more output than appears on screen, and the developer tries to estimate the hidden reasoning by counting visible words and subtracting.

The Messages API supplies the figure itself. On May 27, 2026, responses began including `usage.output_tokens_details.thinking_tokens`, which reported how many of the billed output tokens were extended thinking, meaning Claude's reasoning. No beta header was required. The number is a portion of the billed output tokens, so it should not be added on top of them.

Streaming needs care: the breakdown appeared only on the final `message_delta` event. The chess app's stream handler should read the field from that last `message_delta`, since earlier events in the stream do not carry it.